**"Claude Code" as a name in Agent SDK products**

"Claude Code" and "Claude Code Agent" are names that a product built on the Claude Agent SDK is not permitted to use. Claude Code-branded ASCII art and visual elements that mimic Claude Code are also not permitted. Such a product should keep its own branding and should not appear to be Claude Code or any Anthropic product. The Anthropic sales team answers questions about branding compliance.